An online furniture store runs a weekly agent that rewrites product descriptions. Midway through an unusually large catalog update, the developer doubles the spending limit on the recurring job, yet the session in progress still pauses at the old figure.

This is expected behavior for scheduled deployments in Claude Managed Agents (beta), which start agent sessions on a cron schedule. A deployment copies its `budget` onto a session when it starts that session. Changing the deployment's budget applies only to runs started afterward, and a session that is already running keeps the cap it started with.

In the Python SDK, this update raises the cap to $40 (the amount is in cents) for future runs:

```python
client.beta.deployments.update(
    deployment.id,
    budget={
        "type": "limit",
        "max_list_cost": {"amount": "4000", "currency": "USD"},
    },
)
```

To give the current catalog run more headroom, the developer changes the cap through the session itself.